Preparing for a lost or stolen device in Claude Enterprise starts before the incident, with an Enterprise Admin API key holding both `read:members` and `write:members`. During the incident, find the member by email; in the Python SDK that is `client.organization.users.list` with the address passed as `email`. Because variants of an address also match, verify the identity returned. Then pass the member's `id` to `POST /v1/organizations/users/{user_id}/sign_out`, a beta endpoint that signs them out while they remain a member.